**Which ports does a URL pattern cover when I leave the port out?**

I always thought a URL pattern with no port meant "any port." In Claude Code, my `https://mcp.example.com/*` allowlist entry isn't matching our MCP server on a custom port, though.

Leaving out the port doesn't always mean any port. For a `serverUrl` entry in Claude Code's MCP allowlist or denylist, the result depends on how the hostname is written. A fully spelled-out hostname matches the scheme's default port alone, which is 443 for `https` and 80 for `http`. A hostname that has a `*` in it matches every port.

So `https://mcp.example.com/*` allows port 443 only, which explains your miss, while `https://*.example.com/*` allows any subdomain of `example.com` on any port. Writing the port into the pattern, as in `https://mcp.example.com:8443/*`, covers a server on that custom port.